A sports-league scheduler has a long fixture calculation underway when its agent reports that it isn't permitted to run. The developer leaves the progress spinner on, expecting the calculation to finish in the background as it did after earlier failures.

It won't finish. The scheduler uses Claude Managed Agents (beta, header `managed-agents-2026-04-01`) with async tools, in which scripts carry out the agent's tool calls. An `exhausted` error is a `session.error` event whose `retry_status` has the type `exhausted`. When it occurs because the thread isn't allowed to run, or isn't allowed to use its model, it doesn't count as a stop. The server ends the thread's scripts and closes their calls, including calls waiting on the developer.

The app should clear the spinner and watch for results with `is_error` set to `true`: `agent.tool_result` for built-in tools, `agent.mcp_tool_result` for MCP tools, and `user.custom_tool_result` for custom tools.